A volunteer is building a newsletter tool for a community garden and wants Claude to hand back finished Word documents. Before writing code, she wants a checklist of what to set up.

Agent Skills, which are folders of instructions, scripts, and resources that extend Claude, cover the job through Anthropic's pre-built `docx` Skill. Using Skills through the API has two prerequisites. The first is credentials, either for the Claude API or for a cloud platform that offers Skills. The second is the code execution tool in the request's `tools` array, written in Python as:

```python
tools=[{"type": "code_execution_20250825", "name": "code_execution"}]
```

Because Skills depend on code execution, the chosen model must be one that supports that tool. With those pieces ready, she lists the Skill in the `container` parameter of her Messages API request.